**Is the first item in `content` always the answer text?**

*Reviewing a pull request that does `echo $message->content[0]->text;`. The author says Claude's reply is always element zero. True?*

No, and the line can throw. In the Anthropic PHP SDK, `$message->content` is an array of polymorphic blocks, meaning that its elements can be of different classes: `TextBlock`, `ToolUseBlock` or `ThinkingBlock`. Accessing `->text` on element zero throws whenever that element is not a `TextBlock`.

Extended thinking is a typical trigger, because a `ThinkingBlock` then comes ahead of the text. On Claude Opus 5.6, Claude Sonnet 5.6 and Claude Opus 5.5, thinking is always on. Ask the author to test each block's type before reading from it:

```php
foreach ($message->content as $block) {
    if ($block->type === 'text') {
        echo $block->text;
    }
}
```